A museum audio-guide company writes tour scripts with Claude for dozens of institutions and plans a tier in which data isn't retained. A developer's draft rule says that any museum that pays for the tier gets it.

Payment is not a route to eligibility on Claude Platform. To offer zero data retention (ZDR) to its own customers, called end customers, a platform relies on Anthropic's eligibility check, which covers certain models. A museum can qualify in two ways: it appears on Anthropic's eligibility list, or it meets criteria that Anthropic approved in writing. Whichever way applies, the museum must also have a direct agreement with the audio-guide company. A museum on the list but without that agreement doesn't qualify. The company must not start serving anyone else with ZDR, so the rule needs both tests: a direct agreement, plus the list or the approved criteria.